Federation configuration on Claude Platform can live in a repository, be applied by a CI pipeline, and be copied from one organization to the next. What makes this possible is the set of Workload Identity Federation endpoints in the Admin API, found under `/v1/organizations`. They handle service accounts, federation issuers and federation rules, resources you would otherwise set up by hand in the Claude Console. One piece stays manual: a rule that grants a workload the `org:admin` scope must be created in the Console.